# Decision guide: choosing `SubscriptionFilter` fields in MCP 2026-07-28

In version 2026-07-28 of the Model Context Protocol (MCP), a client selects its notifications through a `SubscriptionFilter`, sent as the `notifications` param of a `subscriptions/listen` request. The filter defines four fields, three booleans and one string array, and each of them is optional.

| The client needs to know when | Field | Type | Notification received |
|---|---|---|---|
| the tool list changes | `toolsListChanged` | boolean | `notifications/tools/list_changed` |
| the prompt list changes | `promptsListChanged` | boolean | `notifications/prompts/list_changed` |
| the resource list changes | `resourcesListChanged` | boolean | `notifications/resources/list_changed` |
| a specific resource is updated | `resourceSubscriptions` | string array | `notifications/resources/updated` |

**For list changes,** set the matching boolean to true. A client that shows both tools and prompts to its user would set `toolsListChanged` and `promptsListChanged` in the same filter.

**For resources,** decide which question is being asked, because two fields sound alike. `resourcesListChanged` concerns the list of resources as a whole. `resourceSubscriptions` concerns individual resources: it holds URIs, and the client gets `notifications/resources/updated` for the URIs that it names. A client that wants both kinds of event sets both fields:

```json
"notifications": {
  "resourcesListChanged": true,
  "resourceSubscriptions": ["file:///project/config.json"]
}
```

**For a client being migrated,** look for calls to `resources/subscribe`. That RPC has been replaced, so the URIs that were passed to it now belong in `resourceSubscriptions`.

**For anything unneeded,** leave the field out. The server MUST NOT send notification types that were not explicitly requested.